`"drop_block"` must be repeated when it stands in for stripping thinking by hand. For turns kept after a cut or after a summary your code wrote, this value of `thinking.block_binding.prefix_mismatch_behavior` (Claude API beta header `thinking-binding-controls-2026-08-01`) has to appear on every request that includes those turns. It does not rescue the reasoning: Claude Fable 5.1 and other models with preserved thinking read the turns without it, and output tokens can increase. In Python, reuse one config on each call:

```python
THINKING = {
    "type": "adaptive",
    "block_binding": {"prefix_mismatch_behavior": "drop_block"},
}
```